A deprecation warning began to appear in the logs of some Claude Desktop third-party (3P) deployments with v1.12603.1 (2026-06-11), even though their existing configurations continued to work. The cause was the value `"sso"` in the managed configuration key `inferenceGatewayAuthScheme`, which that release deprecated. The setting that took its place was `inferenceCredentialKind` with the value `"interactive"`.